Mei manages a team migrating a large media server, and one of her engineers argues that every translating agent should build its output right away to catch errors early. She wants to understand why the recommended setup forbids that.

The Claude Code Migration Kit bans the compiler inside the translation loop through deny rules in `settings.json`, and it gives two reasons. The cheap reason is load: an expensive build run by 64 agents independently "turns the machine into a space heater." The important reason is Step 3's contract, "drafts don't need to compile." The kit holds that an agent that can compile will start optimizing for the compiler instead of the rulebook (`RULEBOOK.md`), playing it safe and translating less.

Since her build is expensive, Mei keeps the compiler rules and leaves compilation to Step 4. The kit advises otherwise only when typechecking is cheap.